A tutoring app should hand a student's question to a second model when the first one does not deliver an answer. The developer would like to name the backup model in the request and let the server handle the switch. The app calls Claude through Amazon Bedrock.

That approach is server-side fallback, set through the `fallbacks` parameter, and it is not available on the `bedrock-mantle` endpoint of Claude in Amazon Bedrock. Requests to `/anthropic/v1/messages` on that endpoint should leave `fallbacks` out.

The replacement is the client-side fallback pattern, in which the switch is handled on the application's side instead of the server's. Both the primary and the backup model need Bedrock model IDs, which carry the `anthropic.` prefix, for example `anthropic.claude-opus-4-8` and `anthropic.claude-sonnet-5`. The AWS account also needs model access enabled for each model the app intends to use.